The expected baseline in the knowledge graph evaluation of Anthropic's claude-cookbooks repository is a set of precision, recall and F1 ranges for entities and relations. Those ranges were recorded with `claude-haiku-4-5` and the extraction prompt from the guide. The scoring script, `eval_extraction.py`, now defaults to a different model, `claude-haiku-5-5`, so the script has to be re-run to refresh the numbers.